`CONNECTORS.md` is a file at the root of a Claude Cowork plugin that Anthropic's create-cowork-plugin skill calls for whenever the plugin uses `~~category` tool placeholders. It explains that each placeholder stands for whatever tool the user connects in that category, and lists them in a table. The skill's template has these rows:

```markdown
| Category | Placeholder | Options |
| --- | --- | --- |
| Chat | `~~chat` | Slack, Microsoft Teams, Discord |
| Project tracker | `~~project tracker` | Linear, Asana, Jira |
```